Replacing a Compliance Access Key or Console Admin API key does not force an integration to discard its saved place in Claude Compliance API results. The new key can continue from the position stored under the old one, even after the old key is deleted as the final rotation step. This works because a pagination cursor is tied to the organization, and the key that obtained it is not part of its scope.